**My notes say the Claude API caps every request at 32 MB. Still right?**

Not on the first-party Claude API, where the maximum depends on the endpoint. The 32 MB figure applies to Sessions, Agents, and Environments, the beta APIs for Claude Managed Agents. The others accept more:

| Endpoint | Maximum request size |
| --- | --- |
| Messages, Token Counting | 128 MB |
| Message Batches API | 256 MB |
| Files API | 500 MB |
| Sessions, Agents, Environments | 32 MB |

A request over its endpoint's limit gets a 413 `request_too_large` error. A 100 MB request, for example, fits within the Messages limit but is rejected by the Sessions API. Cloud platforms that offer Claude set their own size limits.